**Poptin plugin for Claude: audiences, popups and click data**

"Email Marketing & Pop Ups - Poptin", the Poptin plugin in the Claude marketplace, goes beyond drafting email. Its listing says users can build audience segments based on subscriber activity, compare popup conversion rates by device, and pause or resume popups and forms that already exist. The listing adds that users can see which campaigns get the most clicks and use those insights to plan their next offer.